The dated identifier `claude-haiku-4-5-20251001` names a pinned snapshot of Claude Haiku 4.5 on the Claude API, that is, one exact version of the model. A shorter name, `claude-haiku-4-5`, exists as a convenience alias and resolves to this snapshot. Both strings lead to the same model version, but only the dated one spells out which snapshot is meant. Claude Haiku 4.5 is a legacy model, and Claude Haiku 5.5 is the current Haiku model.